Careful limits and US-only inference were configured long ago on the workspace behind a municipal permit-lookup assistant. Its developer has just had an admin create another workspace, to separate customers eligible for zero data retention (ZDR) from the rest, and expects the old configuration to carry over. On Claude Platform it doesn't: a new workspace copies nothing from other workspaces' settings.

Before any traffic goes through it, check its spend limits and rate limits. Because this product uses US-only inference, check the new workspace's data residency settings too. One more condition depends on how the company got ZDR. If it signed ZDR terms outside the Verification Portal, the portal where the Platform Zero Data Retention terms are accepted, it should ask its Anthropic account team before sending requests through the new workspace.